**Classifying rate-limit messages without a copied list**

An application that sorts rate-limit messages by their prefixes would otherwise keep its own hand-mirrored list. Release 0.3.211 of the Claude Agent SDK for TypeScript began exporting the prefixes, grouped into buckets, for exactly this classification. The exports were released as `@alpha`. The group consists of `USAGE_LIMIT_ERROR_PREFIXES` and its sibling exports.